# Code review: matchers in a Claude Code hooks configuration

A teammate submitted these Claude Code hooks (shell commands run on lifecycle events, each narrowed by a `matcher`):

```json
{
  "hooks": {
    "PostToolUse": [
      { "matcher": "Edit, Write",
        "hooks": [{ "type": "command", "command": "prettier --write ..." }] },
      { "matcher": "Bash",
        "hooks": [{ "type": "command", "command": "jq -r '.tool_input.command' >> ~/.claude/command-log.txt" }] }
    ],
    "PreToolUse": [
      { "matcher": "mcp__github__.*",
        "hooks": [{ "type": "command", "command": "echo \"GitHub tool called: $(jq -r '.tool_name')\"" }] }
    ],
    "SessionEnd": [
      { "matcher": "clear",
        "hooks": [{ "type": "command", "command": "rm -f /tmp/claude-scratch-*.txt" }] }
    ]
  }
}
```

**`"Edit, Write"`: approved.** A comma separates alternatives just as a pipe does, so this equals `"Edit|Write"`.

**Bash log: fix the description.** The pull request says it records every command attempted. `PostToolUse` fires after a command succeeds, so the file collects successful commands, read from `tool_input.command` in the JSON on stdin.

**GitHub MCP log: change requested.** The `echo` writes to stdout. Redirect it: `echo "GitHub tool called: $(jq -r '.tool_name')" >&2`. Stderr sends the message to the debug log and keeps stdout free for JSON output.

**Cleanup: confirm the intent.** With `"matcher": "clear"`, the `SessionEnd` hook runs only after `/clear`. Scratch files survive a normal exit.

**Proposed follow-up: will not work.** The author plans to add a `Stop` hook filtered by a matcher. `Stop` does not support matchers and fires on every occurrence. The same holds for `UserPromptSubmit`, `PostToolBatch`, `TeammateIdle`, `TaskCreated`, `TaskCompleted`, `WorktreeCreate`, `WorktreeRemove`, `CwdChanged` and `MessageDisplay`.